With only a minute between calls, the head of a family office wants the conclusion about a stock first and the evidence afterwards, in case she has time to dig in. The output format of the `/research-equity` command matches that order. The command comes from the partner-built LSEG Financial Analytics Plugin in Anthropic's financial-services GitHub repository.

It tells Claude to present its work as a structured research note. The note leads with the investment thesis summary, the case for or against the stock, in 1-2 sentences. Detailed supporting sections with tables follow. The report's contents include the consensus estimates table, historical financials summary, valuation metrics, price performance and macro backdrop. She can read the opening sentences before her next call and return to the tables later to check the figures behind them.